WRTN, a consumer AI aggregator in South Korea and Japan, chose Claude for its ability to engage naturally with users, particularly in Korean. CPO and co-founder Djay Lee said: "Claude has a more natural Korean tone and emulates human language better, understands intent, and knows how to speak sentimentally." WRTN also judged that Claude followed prompts more strictly than other models, which suits character-based interactions. Anthropic's case study reports these as WRTN's reasons and names no Claude model version.